An administrator who wants to check a Claude Code mod (a plugin with code that runs inside Claude Code) before users install it needs two lists: the events the mod receives and the mods API methods it calls. Both appear, with no need to execute the mod, in output like this:

```text
  ❯ ./register.js hooks: session.start, tool.call, ui.render{component=Pane} (default matcher key: plugin)
  ❯ ./register.js calls: $.fs.read, $.http.fetch, $.store.set, $.ui.open
```

Events follow the `hooks:` label and methods follow `calls:`. The command that prints them is `claude plugin validate`, run in the shell on the plugin's directory, as in `claude plugin validate ./some-mod`.